# Code Review: Splitting a Migration Job Into Separate MCP Tools

**Change under review.** A Model Context Protocol (MCP) server wraps an existing code migration system. The author proposes two tools per migration job and plans to repeat the pair for every long-running operation:

```text
create   starts the migration job
get      returns the job's status or result later
```

**Comment 1: this is a known workaround.** The MCP Tasks proposal SEP-1686 (created 2025-10-20) described the same split in Amazon's code migration servers, where jobs took minutes to hours. The split forced models to manage state and to poll for completion over and over, and developers had to replicate the hand-rolled mechanism across many tools.

**Comment 2: job names are a risk.** SEP-1686 reported that one team debugged a model, unnamed in the proposal, that hallucinated job names if it had not first listed them. Each added pair enlarges the toolset that must be validated against this failure, and the proposal called that validation time-consuming and error-prone.

**Comment 3: one pattern could serve all the tools.** SEP-1686 introduced tasks, which wrap a request so that it can be polled by task ID. For this very case it claimed direct support: native polling of tool state at the data layer, a tool pushed to the background while other work in the chat session proceeds, and deterministic polling and result retrieval.

**Comment 4: keep the server small.** According to the proposal, an implementer wrapping an existing workflow system need not add state management, persistence or monitoring infrastructure, and can concentrate on mapping the existing API to tasks instead of depending on agent polling or writing a server that only polls another service.

**Before reworking.** SEP-1686 is historical and covers the experimental feature in the `2025-11-25` specification. The draft specification defines tasks in the `io.modelcontextprotocol/tasks` extension (SEP-2663).